**Why the Claude Tag API may refuse to remove an active channel**

Slack channels still in use get protection from deletion: while Claude is on in a channel, the Claude Tag API usually rejects a request to remove it. A Claude Enterprise organization using this beta API therefore turns Claude off first. The step takes the channel's `slch_` ID and a change to the channel's settings, where the field to set to `false` is `enabled` (`Enabled` in C# and Go).